**Total beginner here. How do I open Claude Cowork, and what should I try first?**

Select Cowork in the mode picker on the home page. If you haven't tried Claude Cowork before, there are two suggested ways to begin. One is to install a plugin for your role. The other is to pick an ambitious task that spans many steps, files or sources. A bigger job makes sense as a first try because Cowork is meant for delegation: you describe the goal, Claude works across your files and tools, and you review the finished result. A quick one-off question is better asked in Claude Chat.